A 64-bit Zoom Meeting SDK project on Windows needs two vcpkg packages built for the `x64-windows` triplet, vcpkg's name for the build target, while a 32-bit project takes the same pair with `x86-windows` instead:

```powershell
.\vcpkg install jsoncpp:x64-windows
.\vcpkg install curl:x64-windows
```

Developers may also, if they choose, run `$env:VCPKG_DEFAULT_TRIPLET = "x64-windows"` to make x64 the default. Those packages, jsoncpp and curl, are what the Meeting SDK Windows reference in the partner-built Zoom plugin for Claude lists under "Required Libraries".